An admin of a Claude organization who revokes a member's trusted devices and signs them out of all active sessions leaves a record in the Compliance API activity feed, including when the attempt fails partway. A partial run shows `completed` as false: the credentials tallied in `devices_revoked_count` and `sessions_revoked_count` were revoked, but the operation did not finish. The affected member appears by tagged ID in `user_id`. In GET `/v1/compliance/activities` results, this event has the type `org_user_trusted_devices_revoked`.